After moving his team's Claude Desktop on 3P (third-party deployment) to Microsoft Foundry, a developer notices that every connected tool's definition is placed in the context window up front. At his previous job, behind an ordinary gateway, definitions loaded only when needed.

What he misses is MCP tool search, which loads MCP tool schemas on demand. It is off by default on three kinds of deployment:

- Microsoft Foundry
- a Claude apps gateway whose policy has `code` settings
- any provider other than **Gateway** configured with a custom base URL, unless the URL is at Amazon's or Google's own host

On these, Claude Desktop also turns off Claude Code's other experimental beta features, apart from the provider's Auto mode review and the per-turn control and thinking values. Setting `toolSearchEnabled` to `true` turns tool search on, but requests can fail with HTTP 400 if the proxy or provider doesn't accept the beta headers and fields.